Before rerunning anything, a wedding-planning startup's developer wants to know which files the initialization container touches and whether existing signing material survives. The vendor-directory tools use a Claude Enterprise MCP tunnel on Docker Compose.

The setup component, run from the deployment directory, writes two things to `data/`: its certificate authority (CA) and the proxy's server certificate. A CA that it finds already in `data/` is kept.

So the directory must stay through a rerun, because it can hold a CA that is already on the tunnel. Run setup only when a step or fix requires it, and only on the first host; on an added host it can add a second CA and replace that host's certificate. For research preview tunnels, this applies from release 3.0.0.